**Q: When TAMKO fixed the restart problem on its Columbus line, did people still make the physical changes, with AI mostly pointing to what to change?**

That is how CEO David Humphreys described it: "Our people made the changes. AI did the heavy lifting of figuring out what to change." At TAMKO Building Products' polyester mat plant in Columbus, Kansas, the team gave AI years of process data, engineering drawings, equipment models and operating manuals. Many of those were in Italian, because an Italian company built the plant.

The team also changed its question. Instead of finding one problem, fixing it and moving to the next, it asked what the best settings for the whole line were and what it was missing. TAMKO's people then took the best ideas to the floor, optimizing production settings, installing new equipment and adding automated controls.